**What a first-time paid Claude user may be able to redeem**

Someone who has never held a paid Claude subscription and now wants to try one belongs to the group that Claude's coupons and promotions are generally reserved for. Prior payment history is what usually matters here. A person who pays for a plan today, or who paid for one earlier and then stopped, is not trying a paid plan for the first time and generally cannot use these offers. App Store subscribers on iOS or Android are also unable to use promotions for now.